**Need one field out of a Claude API response in the `ant` CLI. Pipe to jq?**

You don't need `jq` or another separate tool for that. `ant`, Anthropic's command-line tool for the Claude API, has a built-in `--transform` query that extracts fields from the response, and these queries are GJSON transforms. A plain `ant messages create` call prints the full API object, with fields such as `id`, `content`, `stop_reason`, and `usage`. When a script needs only part of that object, supply a `--transform` query and let the CLI do the extraction itself.